List RBAC Group Members, a Claude API endpoint for Claude Enterprise organizations only, responds with an object that has three fields. `data` is an array of `RBACGroupMember` objects. `has_more` is a boolean that reports whether more results exist in the requested page direction. `next_page` is a string or null, and a token in it is sent as `page` on the following request. The endpoint's path is `GET /v1/organizations/rbac_groups/{rbac_group_id}/members`.